Markifact's Meta Ads MCP is what does the advertising work described in the Claude marketplace listing for the Meta Ads by Markifact plugin. According to that listing, it builds campaigns, ad sets and ads for Facebook and Instagram. The listing also says it manages budgets, bids, audiences and creatives, and pulls reports with breakdowns. On changes, the listing states: "Every change waits for your approval."